During a late-night incident, an on-call engineer loosened one sandbox's network rules by hand. His colleague wonders the next morning whether that sandbox could pick up more work with the looser rules still in place.

In the `openshell-policy` quickstart (anthropics/claude-quickstarts), no NVIDIA OpenShell sandbox gets a worker for a Claude Managed Agents session until its policy is proved to allow nothing that the ceiling does not. The ceiling is the signed file stating the most network access that kind of agent may hold. The proof happens at three moments: on the starting policy file before the sandbox is made, on what the gateway made of it after creation, and on what the policy has become each time the sandbox is reused. A hand edit that exceeds the ceiling fails at reuse. The same proof also runs in CI on every policy change.